In Linked billing, the term "connection" means the tie between a customer's Claude organization and a developer's OAuth app. Linked billing is the Claude Platform OAuth (beta) feature through which customers pay for a product's Claude usage from their own organization. The connection comes into being when the customer approves the app, which they do once. It lasts until the customer or the developer ends it.